**Asking Anthropic for a copy, an objection or a deletion**

Someone concerned about their personal data in the training of Claude can ask Anthropic for a copy of it, object to Anthropic processing it, or ask for it to be deleted. Two cautions come with this: such rights have limits, and requests that concern the training dataset involve a complex process, though Anthropic makes every effort to respond. Data that Anthropic handles as a processor on behalf of a commercial customer falls under that customer's policies instead. Otherwise, the document that sets out these rights is Anthropic's Privacy Policy.